**Q: For the web search domain filters on `anthropic_beta_bedrock_agent`, I assume I paste full URLs starting with https://, and use `[]` when I want no filter?**

Both assumptions are mistaken. In this resource of the Anthropic Terraform provider, each entry in `allowed_domains` or `blocked_domains` under `tools.agent_toolset_20260401.configs.web_search` is a plain hostname such as "docs.example.com" or "ads.example.com". Leave out the scheme and the port. An optional path suffix after the hostname is accepted.

An empty list is rejected, so `allowed_domains = []` or `blocked_domains = []` will not work. When you want no filter, omit the field entirely. Each list also has an upper limit of 64 entries, and the two lists cannot be used together.